**I've always assumed monday's AI workspace is meant only for project management offices. Is that right? I work in finance and wondered whether teams like mine use it.**

That assumption is too narrow. According to its Claude Marketplace listing, monday is used by five kinds of teams across the enterprise: PMO (project management office), IT, marketing, finance and operations. Finance is named explicitly, so your team is among the users the listing describes. The PMO is only one entry on that list. The listing's headline is just as broad, presenting monday as an AI workspace, powered by Claude, for planning, running and delivering "every team’s work" with AI and agents.